**An Admin API key is rejected when creating a service account**

An `sk-ant-admin...` key works for most Claude Admin API endpoints, but service account calls and workload identity federation (WIF) calls accept only an `org:admin` OAuth token. Put that token in `ANTHROPIC_AUTH_TOKEN`, and remember that the SDK uses the API key whenever `ANTHROPIC_API_KEY` is set as well. With the token in use, the Python SDK (releases since August 26, 2026) creates the account through `service_accounts.create`:

```python
sa = client.beta.organization.service_accounts.create(
    name="inference-worker", organization_role="developer"
)
```